**Where do I buy a Claude usage bundle, and do I have to apply the discount myself?**

*Usage credits are already turned on for my account. What do I click?*

With usage credits enabled on a Pro, Max, Ultra, or Team plan, buying a Claude usage bundle (prepaid usage credits at a discount) takes four steps:

1. Open Settings > Usage at claude.ai/settings/usage.
2. Click "Buy usage."
3. Select a bundle size: $50, $250, or $1000.
4. Confirm your purchase.

You don't have to do anything to get the lower price, because the discount is applied automatically at checkout. On Team plans, Owners and Primary Owners can make this purchase. Check the size before you confirm, since bundle purchases are non-refundable.